**Q: I'm often away from my Mac and use Claude on my phone. I assume the Tinydot plugin is useless unless the tinydot folder is on the device?**

That assumption is mistaken. The Tinydot plugin for Claude includes a skill called tinydot-sites for this situation. It applies when a person is working on their tinydot sites and the tinydot folder is not on the computer in use. The plugin's listing names Claude on the web, Claude on a phone, and Cowork as the cases. With no local folder to work from, tinydot-sites makes and changes sites through the tinydot connector, which the plugin includes and which connects to mcp.tinydot.com.